With `messages_changed`, Claude API cache diagnostics says that model, system prompt and tools match the previous request, but an earlier entry in `messages` was altered, reordered or removed rather than appended to. Typical causes are truncated or edited history, and assistant turns or `tool_result` blocks that were re-serialized differently on resend. The history should be append-only, with assistant `content` and tool results echoed back verbatim, as in this Anthropic Python SDK line, where `response` is the latest reply:

```python
messages.append({"role": "assistant", "content": response.content})
```